To find where a team has talked about its brand in chat, three places are worth checking: the channels most likely to hold such discussions, the messages people pinned, and the threads. Pins often hold brand guidelines and decisions, while threads show how the brand evolved. The two channels to search before any others are #brand and #marketing. This advice for Slack comes from the search strategies of the discover-brand skill, part of the Brand Voice plugin that Tribe AI built for Claude Cowork.